Working with billing and subscription data through an AI assistant, in natural language, is the purpose of one connector in the Claude marketplace. According to that connector's listing, an assistant can use it both to access such data and to manage it. The marketplace entry is titled Zoho Billing, and the server behind it is named the Zoho Billing MCP Server.